**Q: We push Claude Code managed settings from the claude.ai admin console. If I point them at `/opt/acme/claude-plugins`, the console ships our mod's files to everyone too, right?**

It doesn't. Managed settings delivered from the claude.ai admin console can carry the keys, such as `extraKnownMarketplaces` and `enabledPlugins`, but they can't put the directory on a machine. Have your device management copy the marketplace directory, which holds the marketplace's manifest and the plugin, to the same path on every machine.

Permissions matter here, because a mod is a plugin that runs code inside Claude Code. Make the directory and every directory above it writable only by an administrator, as the managed settings file is. Anyone who can write there can rewrite your mod.